A developer who maintains an MCP server wants to try the redesigned browser inspector against his server as soon as the interface and its underlying engine run together. He has been checking the repository's default branch and cannot tell where the new work will land.

The branch to watch is `v2/main` in `modelcontextprotocol/inspector`. Under the charter of the Inspector V2 Working Group in the Model Context Protocol community, Inspector Core, the shared code that supplies MCP and protocol interfaces to every Inspector front-end, is due to be merged to `v2/main` by the end of Q2. The same criterion requires it to work end-to-end with the Web UI by then. This follows two end-of-Q1 targets, which are finishing the Web UI's components and finalizing the Core architecture. The date is a planned milestone, so he treats it as a target.